Excess cash, concentrated stock, fund concentration, or unintended exposures can be spotted in a portfolio by an advisor working in Claude. A suggested question for the cash case is "Is this portfolio holding too much cash, and what if I put it to work?" These conditions are described as "triggers" in the claude.com marketplace listing for the connector that identifies them, BlackRock Advisor Center.